`rbac_group_` IDs identify groups, and passing one to `DELETE /v1/organizations/plugins/{plugin_id}/installation_settings/{target}` removes that group's own installation setting on an organization-owned plugin. This endpoint is part of the Plugins API for Claude Enterprise organizations. The members of the group are not left without a value. They fall back to the plugin's organization-wide value, or to the setting of a different group that they also belong to.